Uncertainty about who added Claude to a shared Slack channel can cause Claude Tag to set that channel up with the guest policy `restrict`. This happens when Claude is unable to confirm that the person was a full member of your organization, and Claude being off there doesn't prevent it. It applies to Slack Connect channels, which are shared with another organization, and it occurs under Claude Tag read-only mode too. The related Claude Tag API is in beta, for Claude Enterprise organizations only.